The Ordinal connector for Claude lists 24 tools in the Claude marketplace. Every tool name begins with the prefix `ordinal_`, followed by one of four verbs: create, get, list or manage. Examples are `ordinal_get_workspace_context`, `ordinal_get_linkedin_profile` and `ordinal_list_subscribers`. Ordinal is a social media platform that the listing describes as LinkedIn-first and for B2B teams.